**A colleague claims Claude's OpenTelemetry export is "fully ZDR, no fine print." Is that accurate?**

The feature is eligible for zero data retention (ZDR), but there is fine print:

- Restrictions apply to Covered Models.
- Each span has the same ZDR eligibility as the feature that produces it, so eligibility follows the originating feature.
- HIPAA organizations can export metadata.
- SDK spans go directly from your environment to your exporter.
- After delivery, the data is held outside Anthropic by the service you chose, and that service's retention and access controls govern it.

The last point means your observability provider's terms decide how long delivered traces are kept.